**`rel` and `scope` in `Artifact` listings**

`rel` and `scope` are optional fields in the list result of the `Artifact` tool in the TypeScript Agent SDK. They appear only on listings whose scope isn't `"mine"`. `rel` is set per row: `"mine"` means the user owns the artifact, and `"shared"` means it was shared with them. `scope` is set on the output as a whole and records which non-default scope, `"shared"` or `"all"`, produced the listing. Default listings carry neither field.

```typescript
// on each row of artifacts
rel?: "mine" | "shared";
// on the list result
scope?: "shared" | "all";
```